Claude Opus 5 delegates to subagents more readily than prior Claude models did. A subagent is a specialized agent that Claude can assign work to through subagent tools described in the tool definitions. Because the readiness to hand work off is higher, overuse is worth watching for on Claude Opus 5, as it is on Claude Opus 4.6. If delegation becomes excessive, add explicit prompt guidance on when subagents are and aren't warranted. Anthropic's "Controlling subagent spawning" guidance includes a sample damping prompt.